**I keep hearing colleagues mention "Claude for Outlook." I'm new to all this. What actually is it, a separate email app?**

It isn't a separate email app. Claude for Outlook is an add-in, meaning an extension that runs inside Microsoft Outlook, and it brings Claude to your Outlook inbox and calendar. Claude appears in a pane next to your email, where it can triage unread mail, summarize long threads and draft replies. It is one of four Claude add-ins for Microsoft 365. According to Anthropic's Claude changelog, the add-in has left public beta and is available on all paid plans.